Changing a resource that a session already has is done with a POST request in the Claude API beta. The request goes to the address of the individual resource, so it includes both the session ID and the resource ID:

```
POST /v1/sessions/{session_id}/resources/{resource_id}
```

A POST to the shorter path that ends in `/resources`, without a resource ID, adds a resource instead. The POST call that includes `{resource_id}` is the Update Session Resource endpoint.